Managed OTLP (OpenTelemetry Protocol) ingest endpoints, such as Grafana Cloud, are designed for server-to-server export and generally do not answer browser CORS preflights. Claude for M365 exports telemetry from each user's browser, so pointing its custom collector endpoint directly at one of these services generally fails. The browser blocks the export before it sends any authentication header.